**Why Claude ignores what you typed when creating a project**

A user may describe a new project in detail at creation time and then find that Claude shows no awareness of that text in chats. This is expected: two details entered during setup, the project's name and its description, are not accessible to Claude. For information to reach Claude across a project's chats, upload it as project knowledge or save it as project instructions.